Order matters when PHP code both posts a task to a Claude Managed Agents session and listens for the result. Should the `user.message` go out first, any event that happens before the listener connects is absent from the stream. Reversing the two calls on `$client->beta->sessions->events` closes that gap: call `streamStream()` (with its streaming transporter), then `send()`, then start iterating. This practice is called stream-first.